**I've got deletes, creates, updates and reads mixed into one FHIR transaction. Do I have to sort them myself, or what sequence does the server use?**

According to the bundle reference in the `fhir-developer` skill, part of Anthropic's Claude for Healthcare plugin, the entries of a transaction Bundle are processed in a fixed order regardless of how they are listed:

1. DELETE
2. POST
3. PUT/PATCH
4. GET

A GET placed first in the `"entry"` array therefore still runs after every DELETE, POST, PUT and PATCH, and a DELETE placed last runs before the rest. The reference explains that this ordering allows references to work correctly within a transaction. It states the rule for transactions, the all-or-nothing kind of Bundle.